**Is there an Anthropic course that shows how to get Claude Code to follow my coding standards without re-explaining them?**

Yes. Claude Academy has a course called "Introduction to agent skills", and its purpose is to show you how to teach Claude Code your standards once, using skills, so that it applies them consistently. A skill is guidance that you write down in a SKILL.md file, in a place Claude Code reads automatically when a request matches. The course begins with your first SKILL.md and builds toward a full skills-based workflow. You can find it at https://academy.claude.com/courses/introduction-to-agent-skills.